**Unresized and downscaled images in the Claude API**

An unresized image is one that fits both limits of the Claude model being called: the maximum long edge and the maximum number of visual tokens (image cost units, `ceil(width / 28) * ceil(height / 28)`). Claude processes it as sent, and pixel coordinates in the reply apply to it directly. A downscaled image exceeded a limit and was shrunk before processing, so its coordinates must be converted back to the original. The limits are 2576 px and 4784 visual tokens for Claude 4.7 and later models, and 1568 px and 1568 visual tokens for all other models.